**Checklist: taking a Ruby service from Anthropic managed to Google managed Claude**

Moves between the two Claude offerings on Google Cloud can go either way, and you follow the steps published for the destination. This checklist covers what differs for a Ruby service leaving Claude Models on Google Cloud (Anthropic managed) for Claude Models on Google Cloud (Google managed), where Google operates Claude within Agent Platform. Use it alongside those steps.

1. **Prepare the project.** Turn on the Agent Platform API (`aiplatform.googleapis.com`) and grant Agent Platform IAM roles to the identity the service runs as. Look for the Claude models in Model Garden, in the Google Cloud console, which is where you manage this offering.

2. **Swap the client class.** The Anthropic Ruby SDK stays. `Anthropic::GoogleCloudClient` gives way to `Anthropic::VertexClient`. Sibling services make the matching change: C# goes from `AnthropicGoogleCloudClient` to `AnthropicVertexClient`, and PHP from `Anthropic\GoogleCloud\Client` to `Anthropic\Vertex\Client`.

3. **Rewrite older model IDs.** For any model earlier than Claude 4.6, replace the hyphen in front of the snapshot date with `@`:

   ```
   before: claude-haiku-4-5-20251001
   after:  claude-haiku-4-5@20251001
   ```

   Leave the IDs of Claude 4.6 and later models alone, because their Claude API IDs apply on the Google managed offering too.

4. **Revisit hand-built HTTP calls.** Scripts that bypass the SDK need the Agent Platform format. The model belongs in the path, as `.../publishers/anthropic/models/{model}`, and `anthropic_version` belongs in the body.

5. **Check streaming callers.** A Google managed URL finishes with `:rawPredict` or `:streamRawPredict`. Raw HTTP code that streams must target the second, which is a distinct endpoint.